Error code 4735, raised during a token refresh, means that the Zoom refresh token has expired, according to the SaaS OAuth guide in the partner-built Zoom plugin (Anthropic's knowledge-work-plugins repository). The guide's handling is to prompt the user to re-authorize by redirecting them to the authorization route, which is `/connect-zoom` in its example.

```javascript
try {
  await refreshToken(user.zoom_refresh_token);
} catch (error) {
  if (error.code === 4735) {
    // Refresh token expired - prompt re-authorization
    res.redirect('/connect-zoom');
  }
}
```